**The `compatibility` frontmatter field and prerequisites in Agent Skills**

`compatibility` is a frontmatter field of an Agent Skill, and it is where runtime-level requirements should be declared. It accompanies a broader rule for skills that have an agent run commands: prerequisites are written out in `SKILL.md`, the skill's instruction file, with a statement such as "Requires Node.js 18+". The author should not assume that the agent's environment already has the tools that the commands depend on.